An archive digitization assistant for a museum shows an odd split. In some conversations, finished scan jobs are delivered to Claude without trouble. In others, the delivery fails however quickly the scan completes, and the team suspects a bug in its own timing.

Timing may not be the cause. The assistant uses async tools on message threads, the beta Messages API feature (`thread` field, header `message-threads-2026-08-12`) that stores a conversation between requests. Some threads don't accept late results at all, and the only sign is the 404 with `error.details.error_code: "thread_not_found"` on the continue request. That error doesn't state its cause, so it looks the same as an expired thread.

Send the result, catch the error, and replay the conversation from your own copy in a new create request that includes the result.